Two parent companies are merging their hotel-laundry routing software, and one side runs on Microsoft Foundry while the other uses Claude Platform on AWS. The lead developer wants Claude to call the teams' own route-planning function in both places, ideally from a Managed Agents agent.

Custom tools, the functions a developer defines for Claude to call, are offered on all models on both platforms, but the listed APIs differ. The Claude API, Amazon Bedrock, Claude Platform on AWS and Claude Models on Google Cloud (Anthropic managed) offer them through both the Messages API and Managed Agents. For Microsoft Foundry, Amazon Bedrock (bedrock-runtime) and Claude Models on Google Cloud (Google managed), only the Messages API is listed. A design that has to run on both of this company's platforms should therefore define the function in the Messages API request's `tools` and return results as `tool_result` blocks.